**Common mistakes with ANTHROPIC_API_KEY in Claude Code**

`ANTHROPIC_API_KEY`, the environment variable that supplies an API key to Claude Code, is involved in three common problems:

- Setting the variable in a shell configuration file and forgetting about it.
- Changing environment variables without restarting the terminal afterward.
- Assuming the subscription is in use when an API key is configured in the environment.

Claude Code ranks an environment key above a subscription, so an overlooked key leads to API pay-as-you-go charges. The `/status` command shows the active authentication method.